An operations engineer only needs users to answer "proceed or stop?" before his MCP server restarts a service. He is about to write HTML, CSS and click handlers for it and wonders if that is overkill. For a question that plain, the widget-templates reference of the `build-mcp-app` skill (in the `mcp-server-dev` plugin, anthropics/claude-plugins-official) says to prefer elicitation, which uses a native form, over a widget. It points to `../build-mcp-server/references/elicitation.md` in the same plugin for details. The skill's confirm dialog widget, with its Cancel and Confirm buttons, is reserved for cases that need custom styling or context beyond what a native form offers. His restart prompt needs neither, so elicitation fits. A prompt requiring its own styling or richer context would be the case for the widget.